The Theme examples plugin for Claude Code desktop stores the name of the chosen theme per project, under the project folder's path. For a session in a linked git worktree, that path is the matching folder in the repository's main working tree. A session's own choice is stored under the session's id and kept for the 200 sessions that chose last. If the user turns off the fireworks show that goes off when Claude says "merged", the plugin stores that too.